**Our support agent on the Claude API serves 88% of its input tokens from the prompt cache. Good, bad, average?**

Above the median and below the top quarter. In aggregated first-party Claude API usage for the 14 days ending August 23, 2026, agent loops that used caching had a median cache-read share (cache reads as a portion of all input tokens) of 84.2%, with the upper quartile at 91.7%. The top decile reached 94.2% to 94.8% for support, research, data and other agents, and 95.9% or more for coding.

The unit was an organization-day with tool definitions and results, 9 or more prior tool calls per prompt on average, and at least 10 such requests, on the direct API only.